**Q: Say we ship something that the product-legal plugin flagged and it goes perfectly fine. Will the launch-review skill learn from that and ease off next time?**

Not by itself. The launch-review skill in Anthropic's claude-for-legal repository states that it doesn't retroactively calibrate. It rates findings against a risk calibration table, which records what usually blocks, what usually requires work, and what is usually FYI at your company. If a launch turns out fine, or badly, in a way that should change that table, a human updates this file:

```
~/.claude/plugins/config/claude-for-legal/product-legal/CLAUDE.md
```

The skill's default memo format has a "Notes for next time" heading for a pattern that should update the table, but editing the file is left to a person.